Policy that appears both in a system prompt and in a skill file is the first problem that Anthropic's StockPilot workshop addresses. After comparing `LEGACY_PROMPT` with `notify-templates/SKILL.md`, participants following the suggested path replace the prompt with `SHORT_PROMPT` and turn on two skills, `notify-templates` and `weekly-report`. They check the result with `--task F3`. The weekly report task, R9, changes result as well, though participants are told to leave it out because of its roughly 8-minute run. This is Cycle 1 of three.